A logistics manager has two kinds of information to work with: tidy tables of shipments, and a heap of loose material that fits no table. She wants to know whether any large data company lets a business ask questions of both.

Anthropic's customer case study "Snowflake powers enterprise data intelligence with Claude" covers one. It profiles Snowflake as a large software company in North America that uses the Claude Platform. According to the case study, Snowflake enables enterprises to use Claude and gain improved insights from both structured data, like her tables, and unstructured data, like her loose material, while maintaining rigorous security standards. Snowflake's customers interact with their data through the Cortex AI platform, and the case study says Claude enhances the performance of those interactions.